# The Material Contracts Schedule and the Definition That Drives It

A purchase agreement contains representations, or "reps", which are statements of fact about the deal. One of them reads "Schedule 3.X lists all Material Contracts." The material-contract-schedule skill exists to build the schedule that this rep points to. It belongs to the corporate-legal (Corporate Counsel) plugin in Anthropic's claude-for-legal repository on GitHub. It assembles the disclosure schedule from diligence findings, using the purchase agreement's own definition of Material Contract and the layout that the agreement requires.

The definition is made up of prongs, each a separate condition that makes a contract material. The skill treats the agreement's definition as the controlling test and tells Claude to apply it mechanically. A contract that satisfies any single prong goes on the schedule.

To help Claude read the definition, the skill names ten categories of prong that commonly appear:

1. A dollar-value threshold, annual or aggregate
2. Term length
3. A change-of-control or anti-assignment provision
4. Exclusivity or a non-compete
5. Top N customer or supplier contracts
6. Real property leases
7. IP licenses, both in-bound and out-bound
8. Related-party agreements
9. Government contracts
10. Contracts outside the ordinary course

The skill attaches a warning to this list. The categories are things to look for and do not replace reading the purchase agreement. Whatever list the agreement itself uses is the one that controls which contracts are scheduled.